**From private beta to general availability on Google Vertex in TypeScript**

The end of the Vertex API's private beta was recorded on 2024-03-19 in version 0.3.0 of Anthropic's TypeScript package for Google Vertex. About a month before, on 2024-02-13, messages had become generally available in version 0.2.0, which flagged this as a breaking change. Google Vertex support itself dated from 2024-01-23, when version 0.1.0 of the Anthropic TypeScript Vertex SDK was released.